In mid-September 2024, a meal-kit company was about to start an experimental menu-naming project next to its live cooking-help assistant. The engineering lead had four worries: the experiment might overspend, its API keys might get mixed with production keys, its usage would be hard to isolate, and too many people could touch it.

Workspaces, added to the Developer Console on September 10, 2024, answered each worry. They allowed an organization to:

- set custom spend or rate limits,
- group API keys,
- track usage by project,
- control access with user roles.

The lead could give the experiment its own Workspace in the Developer Console with a custom spend limit, keep its API keys grouped there, follow its usage as a separate project, and use user roles to control access.